**Q: Thinking of writing my Agent Skill's helper for Deno. How do dependencies work, and are there packages I should avoid?**

Import specifiers make a Deno script self-contained by default. Use `npm:` for npm packages and `jsr:` for Deno-native packages. In `scripts/extract.ts`, an import looks like this:

```typescript
import * as cheerio from "npm:cheerio@1.0.0";
```

The agent runs the script with one command:

```bash
deno run scripts/extract.ts
```

Version specifiers follow semver: `@1.0.0` selects an exact version and `@^1.0.0` a compatible one. Dependencies are cached globally, and `--reload` forces Deno to fetch them again.

Be careful with packages that have native addons (node-gyp), because they may not work. Packages that ship pre-built binaries work best.